Nadia runs a small translation agency that tracks jobs in Linear. Her automation should post a formatted status note on each job, answer directly under a client manager's question, and fix typos in its own notes.

The Linear GraphQL API handles this with three comment mutations, described in the linear-api skill's reference in Anthropic's claude-tag-plugins repository:

```graphql
commentCreate(input: {issueId, body, parentId})
commentUpdate(id, input: {body})
commentDelete(id)
```

In `commentCreate`, `body` is Markdown, so the status note is written in Markdown. `parentId` is for threaded replies, which is how the automation's answer lands under the manager's question. A typo is corrected by sending new text through `commentUpdate`, and a note posted by mistake is removed with `commentDelete`.